A graduate student in performance engineering wants to have several AI models propose competing versions of a program and keep only the best. She asks whether a company has tried this and what limited it. Datadog did so in September 2025 with BitsEvolve, a closed-loop evolutionary optimization harness.

In BitsEvolve, a council of models generates code variants. A cascade of benchmarks, tests and production observability then decides what survives. Sesh Nalla, Datadog's VP of engineering, called it his first glimpse "that parts of software could be cultivated like living organisms."

The July 21, 2026 claude.com article on Datadog also names the catch. Evolution is only as good as the environment it adapts within, and BitsEvolve's bottleneck was this feedback loop. Her own design would depend in the same way on whatever judges the variants.